**The `archive` form part**

`archive` is the single `multipart/form-data` part accepted by `POST /v1/organizations/plugin_marketplaces/validate_archive`, which checks a zipped marketplace directory for Claude Enterprise organizations through the Plugins API. The endpoint answers `400` when the body uses another format, when `archive` is absent or repeated, when it is not a file part with a file name, or when any other form field accompanies it. It answers `413` when the part, or the request's declared body length, exceeds 32 MB. For a `413`, trim the archive or validate the repository by URL. Python SDK:

```python
client = anthropic.Anthropic()

with open("marketplace.zip", "rb") as archive:
    report = client.organization.plugin_marketplaces.validate_archive(archive=archive)
```